A team that reaches Claude through AWS, Google Cloud or Microsoft can let Claude edit files just as a team on the Claude API can. On AWS, support covers Amazon Bedrock, Amazon Bedrock (bedrock-runtime) and Claude Platform on AWS. On Google Cloud, it covers both the Anthropic managed and Google managed forms of Claude Models on Google Cloud. Microsoft Foundry is supported too. The feature available across all of these is the text editor tool, used through the Messages API.